`/pre-meeting`, a skill in Anthropic's Claude for Financial Advisors plugin that prepares advisors for client reviews, specifies what to pull from the planning platform (for example MoneyGuide). It takes net worth, broken into total, assets and liabilities, and the plan's last-updated date, which dates the plan without saying what changed in it. Two further items are pulled only when the household has a plan: the probability of success, and each goal with its name, initial expense and start year.